Sticky routing is part of server-side fallback, the Claude API beta that retries refused requests on another model. After a fallback model answers, later requests for that conversation that set `fallbacks` go straight to it. The response to such a turn has no `fallback` block in `content`. Its `usage.iterations` holds a `fallback_message` entry and no entry for the requested model. A missing `fallback` block therefore doesn't prove that the requested model answered.